Dana runs a dog grooming shop and worries that she needs two websites: a warm one for pet owners and a technical one for the AI assistants that people now ask for recommendations. The content rewrite reference (`content_rewrite.md`) of the seo-ai-visibility skill addresses that worry. The skill is part of Anthropic's small-business plugin, in the anthropics/knowledge-work-plugins GitHub repository.

The reference explains how to write pages that read well to a customer and quote accurately when a machine reads them. It holds that these two goals "are the same thing more often than the SEO industry admits" (SEO meaning search engine optimization). Its methods serve both readers at once: answer the question at the top, state specific checkable facts, organize pages around real customer questions, and never publish a fact the owner has not confirmed.